A faculty senate chair at a college still undecided about AI must summarize the case for adopting it without dismissing colleagues' fears.

Jeff Rubin, Chief Digital Officer at Syracuse University, laid out such a case in a Q&A with Anthropic about the university's Claude rollout. He said that rather than looking at doom-and-gloom clickbait, Syracuse talked with psychologists, education PhDs and people who have studied cognitive behavior, and came to see a real opportunity. He acknowledged that risks and real concerns exist and that guidelines and guardrails are needed. In his framing, an educational institution can ignore AI, as he said many are doing, or it can prepare students to succeed in the new environment and teach faculty to use AI effectively. His reason: "AI is going to be a life skill. Not just a career skill."